**Two installs, three servers, three entries in claude.ai**

Suppose a Claude Enterprise MCP tunnel already serves `docs` and `search`, both added in claude.ai, and a third MCP server now needs adding while an engineer deploys another install of that tunnel. Only the third server calls for new work, since `docs` and `search` are skipped. For that server, the engineer passes an Owner or Primary Owner its URL, the authentication settings to pick, and an OAuth client ID if there is one. The Owner uses them to create the server's single custom connector.